**Midway through a Claude Managed Agents turn, my custom tools stopped executing. I use the Python session tool runner, and my stream had dropped just before. Related?**

Very likely. In the usual wiring, the runner lives only as long as your own event loop, called `follow_session` here:

```python
async with asyncio.TaskGroup() as group:
    running = group.create_task(runner.until_done())
    await follow_session(client)
    running.cancel()
```

If `follow_session` returns when its stream drops, `running.cancel()` fires and the runner stops, even though the turn is unfinished. The runner's own reconnecting doesn't help once it has been cancelled. A stream can fail or end early with no error, so make `follow_session` reopen it and return only after reading `session.status_idle` with a stop reason other than `requires_action`, or `session.status_terminated`.